A "set aside, and why" log, started in the first round of a binder design campaign and kept running, ends up as dossier topic 8 under Anthropic's binder-gauntlet skill, found in the anthropics/life-sciences repository. Candidates that were dropped belong in the deliverable together with the reason, a principle the skill calls "Reject in the open". Checks that were skipped get similar treatment: under "Not run ≠ passed", each one is recorded as not checked and the reason is given.